**Briefing: What Gemini MCP Can See in a Trading Account**

*Subject.* Gemini MCP is listed as "Gemini" in the Claude plugin marketplace on claude.com. It connects Claude to the Gemini digital-asset exchange, and its listing describes a secure read-only plugin reaching live crypto markets, prediction markets and the user's trading accounts. This briefing deals with the account side.

*What is visible.* The plugin opens the user's own Gemini trading data to the assistant. That data includes balances, positions, open and historical orders, account summaries and the user's trades.

*Which tools are involved.* The account tools are `gemini_list_balances`, `gemini_list_derivative_positions`, `gemini_list_orders`, `gemini_get_order_status` and `gemini_list_trades`. A further tool, `gemini_auth_status`, is named for authentication status.

*Limits on access.* Account access is read-only. The listing makes a specific statement about the server: "The server never stores your credentials or moves funds." This is the listing's own claim about how the plugin operates.

*How the listing frames the result.* It presents Gemini MCP as "a safe, transparent bridge" between AI assistants and the exchange. In that account, an assistant can reason over both the market and the user's portfolio, while the user stays firmly in control. The two halves of that description match the plugin's two kinds of access: public market data on one side, and a read-only view of the user's own trading data on the other.